**Index data tools in the MSCI Connector**

The MSCI Connector for Claude includes six tools whose names refer to index data:

- `get_index_dashboard`
- `search_index_indexes`
- `search_index_datapoints`
- `search_index_securities`
- `fetch_index_data`
- `fetch_index_timeseries`

One name starts with `get`, three start with `search` and two start with `fetch`. Index research is among the areas that MSCI says the connector covers, with access to its proprietary data and analytics being entitlement-based.